Two losses land on a supervising attorney's desk in the same week: a California civil judgment and a small claims decision. A student has calendared both appeals two months out, and the attorney suspects one is wrong.

The California plausibility bands in Anthropic's legal-clinic plugin (Claude for Law School Clinics), which are rough windows for checking a student's dates, treat the two differently. A civil notice of appeal is put at about 60 days after notice of entry, citing CRC 8.104, and the triggering event (notice served vs. mailed) has to be confirmed. A small claims appeal is put at about 30 days after the clerk mails notice of entry, citing CCP § 116.710, with a note of limited de novo scope.

The small claims date is the one outside its range. The student should recompute it against the rule, since the bands are not holdings.